**OAuth2 > URL Generator** in the Discord Developer Portal produces the link that adds your bot to a server for the Claude Code Discord channel, a research preview plugin that pushes Discord messages into a running session. Select the `bot` scope and enable these permissions:

- View Channels
- Send Messages
- Send Messages in Threads
- Create Public Threads
- Read Message History
- Attach Files
- Add Reactions

Open the generated URL to add the bot.